**I assumed AI-written job postings always come out generic. Can Claude write one that sounds like our team?**

It can, if you give it your team's own material to work from. Build a Claude project as a job description generator. A project is a workspace with a knowledge base, meaning documents you upload once and Claude references in all of that project's chats. Gather your past job descriptions, team charters and internal headcount request documents, and add them to the knowledge base. When a role opens, start a chat in the project and draft the description together with Claude. With those documents available, the draft can reflect the work your team really does and its culture.